**Q: How do I link a file that was added to a Claude Code session back to its original upload event?**

Join on the file's ID. In the Compliance API feed (GET `/v1/compliance/activities`), the `ccr_session_file_added` activity has a `file_id` field, such as "file_01HX...", that names the Files API file added to the Claude Code session. The `platform_file_uploaded` activity for that file carries the same ID. You can fetch both types together:

```
GET /v1/compliance/activities?activity_types[]=ccr_session_file_added&activity_types[]=platform_file_uploaded
```

The join works only for files that went through the Files API, because `file_id` is omitted when the file was not uploaded that way. Also remember that not every file added to a session produces a `ccr_session_file_added` activity in the first place.